`ipRules`, part of an Azure Key Vault's `networkAcls`, must contain Anthropic's outbound IP addresses when the vault serves Claude's customer-managed encryption keys (CMEK) and `networkAcls.defaultAction` is `"Deny"`. The other accepted default action is `"Allow"`. With `"Deny"`, run the `az keyvault key` commands from an address that the vault allows. In both configurations, `publicNetworkAccess` has to be `"Enabled"`, because private endpoints aren't supported.

```bash
az keyvault show --name <your-vault-name> \
  --query "{pub:properties.publicNetworkAccess, net:properties.networkAcls.defaultAction, ipRules:properties.networkAcls.ipRules}"
```